**Q: I'm nervous about letting an AI loose on my Fusion file. If I run a wall-thickness sweep with design-space-explore, what happens to my original model, and how would I undo it?**

The `design-space-explore` skill in Anthropic's Claude for Manufacturing plugin instructs Claude never to modify the base CAD model in place. Each variant is created either as a new document or as a clearly named configuration of the base. Because the original is not changed, the skill says there is nothing to approve or roll back on it. Step 7 of the workflow also tells Claude to state what was created and where. The variants are meant to be consistently named in the CAD system and traceable back to the parameter set that produced them.